The developer of a ferry operator's timetable assistant has two complaints. He cannot see what the Claude agent did or how much it used on a busy holiday, and his backend learns about changes only by checking repeatedly.

Claude Managed Agents addresses the first with observability features: it exposes logging, tracing and usage telemetry. Logs and traces help him follow the holiday activity, and usage telemetry speaks to consumption.

Webhooks address the second. A webhook is a notification delivered to an endpoint on his server. He registers that endpoint, then verifies the HMAC signature on deliveries. HMAC is a keyed signature used to check that a message is authentic. Webhooks have a set of supported event types, so he should confirm that the event he cares about is among them.